Rotating a credential doesn't always stop the work that was set up with it. On a self-hosted Claude Managed Agents server, one kind of scheduled deployment (an agent that runs at set times) keeps starting runs after the credential behind it has been replaced, and those runs have the access of an administrator. These are the scheduled deployments that were created with the server API key rather than with a person's sign-in.